Zoom Agentic Search answers questions inside Claude using the latest meeting summaries, work conversations, documents and connected third-party sources. Anthropic announced it as a productivity addition to Claude Marketplace on November 4, 2026. By Anthropic's account, teams get permission-aware results without analyzing raw transcripts or chaining tools together.